**A shared lookup store and an agent that fetches web pages**

Many sessions consult one product glossary kept in a Claude Managed Agents memory store, and the agent also fetches web pages. If a page carries a prompt injection that succeeds, the default `read_write` attachment lets malicious text be written into the glossary, where later sessions read it as trusted memory. User-supplied prompts and third-party tool output open the same path. The agent never has to edit this glossary, so, like any reference store in this beta feature, it should be attached with `"access": "read_only"`.